# Structured outputs and tool use on Claude Fable 5.2

An application that moves from a Claude Opus model to Claude Fable 5.2 keeps most of its tool code. Claude Fable 5.2 shares the Messages API and tool use patterns of Claude Opus 5.5. Both models always think adaptively, meaning the model determines when and how much to think, and both reject forced tool choice with a 400 error. Structured outputs, requested through `strict: true` and `output_config.format`, need closer attention for two separate reasons.

The first is size. Claude Fable 5.2 has lower schema complexity limits than Claude Opus 5.6. The count of strict tools illustrates the gap: 256 are allowed on Claude Opus 5.6 and only 20 on Claude Fable 5.2. An agent that declares 35 strict tools is within the Claude Opus 5.6 count and gets a 400 error on Claude Fable 5.2, as does a request over any of the other limits.

The second is organization setup. Where an organization uses customer-managed encryption keys (CMEK), Claude Opus 5.5 supports structured outputs and Claude Fable 5.2 doesn't support them at all. Trimming schemas doesn't help in that case. Requests being moved should drop `strict: true` and `output_config.format`, and the application takes over the job of validating output.

For Claude Opus 5.6 users, schema limits are one of four topics to plan first, alongside thinking blocks on model switches, fallback models and prefix checks. The steps written for Claude Opus 5.5 follow afterward, with `claude-opus-5-6` as the model ID being replaced. Those two Opus models have the same prices, rate limits and default effort.